**How should I treat a Claude API feature labeled beta when I can't find it marked HIPAA-eligible anywhere?**

Treat it as not covered. Features in beta are generally outside Anthropic's Business Associate Agreement (BAA), the contract behind HIPAA-ready Claude API access. The exception is a beta feature that Anthropic's feature eligibility table for API data retention explicitly lists as eligible. Without that listing, keep protected health information (PHI) away from the feature. A request that succeeds isn't proof of coverage either, and your signed BAA is the official source of truth for which features are covered.

While you're noting exclusions, add one that has nothing to do with beta status: flagged content and legal holds are not covered by HIPAA readiness.